The term "tool implementations," in Claude's computer use environment, means integration code that converts an abstract request, for example "move mouse" or "take screenshot," into an actual operation on the virtual desktop. The term "agent loop" means the program handling communication in both directions: Claude's actions go to the environment, and results such as screenshots and command outputs return to Claude. Put briefly, the loop moves the messages and the implementations do the work. Both are among the five parts of the sandbox that computer use requires.